Looking up one MCP tunnel in the caller's own organization, when its ID is already known, is the job of an Anthropic Admin API request that places the ID in the URL path:

```
GET /v1/organizations/tunnels/{tunnel_id}
```

This request is named Get Tunnel. It carries a deprecation notice and is scheduled for removal once a migration window has passed, so new work should not be built on it. New integrations should use `/v1/tunnels` on the Claude API.